Aiko tests an internal tool that lets museum staff remove outdated exhibit notes from their guide agent. The tool shows a green tick after each removal, but it currently does so without looking at the reply. She wants to know what a successful answer looks like so that her test can check for it.

The tool calls the beta Delete a Memory endpoint of the Claude API on Amazon Bedrock, `DELETE /anthropic/v1/memory_stores/{memory_store_id}/memories/{memory_id}`. As confirmation, the endpoint returns a `BetaManagedAgentsDeletedMemory` object. The example response with status 200 is:

```json
{
  "id": "id",
  "memory_id": "memory_id",
  "type": "memory_deleted"
}
```

Aiko's test can look for status 200 and a `type` of `memory_deleted` before the tick appears. The object confirms that the memory was deleted. The memory's versions are not deleted with it and remain available through List Memory Versions while they are retained.